On a train with patchy coverage, a freelance web developer named Ingrid sees a message in Claude Code that mentions her network and assumes her request is already lost. She gets ready to retype the whole prompt.

The message is this banner:

```text
Waiting for API response · will retry in … · check your network
```

Claude Code shows it once at least 20 seconds have passed with no data received for a request. It does not report a failure. The request is still open, and the countdown marks the moment when Claude Code will abort the stalled connection. Ingrid doesn't need to retype anything while the banner is counting down.

A colleague who remembers a quicker warning is thinking of older releases: before Claude Code v2.1.185, the banner appeared after 10 seconds and was worded differently.